**Configuration review: a Linked billing app before its first submission**

A reviewer looks over a new Linked billing app, which lets customers link their organizations so that requests can be billed to them. Linked billing belongs to Claude Platform OAuth, a beta whose behavior can change. The app's status in the Claude Console is **Testing**, and the organization has proven no domains yet.

```text
Homepage:               a page on the hosting service's shared domain
Redirect URIs:          https://auth.example.com/callback
                        http://localhost/callback
Client authentication:  not set up
Planned launch:         tomorrow
```

**Homepage.** A hosting service's shared domain doesn't qualify. Move the homepage to a domain the team owns, such as `https://www.example.com`, and confirm that someone can edit its DNS records. That access is unnecessary only when the organization has already proven the domain.

**Redirect URIs.** Each one must sit on the homepage's hostname, minus a leading `www.`, or on a subdomain of it. With the new homepage, `auth.example.com` passes. The `localhost` entry passes as a local URI, as would `127.0.0.1` or `[::1]`. The rule also lifts when already-proven domains cover the homepage and every non-local URI.

**Client authentication.** This blocks publishing until it's set up.

**"But these settings saved without complaint."** For an app in testing, the Console checks for proven domains only at publish time. Once the status is **In review**, it refuses a change unless the homepage and all non-local redirect URIs are already on proven domains, and it offers no way to prove one until the review ends. Settle the domains now.

**Launch date.** Tomorrow is too tight. Publishing can ask for a DNS TXT record, and DNS changes can need up to 48 hours. The **Prove your domain** step in the checklist on the app's page sets the homepage and hands out the record ahead of time.